For the details of why and when Anthropic restricted or banned a Claude Platform user profile, read the entries describing each open action. `opened_at` gives the opening time and `reason` the cause. `expires_at` says when the action ends by itself, or is `null` if it has no end date. `type` separates a `restriction` from a `ban`, and `id` holds an `enac_` identifier. The `action` field, meant for what the end customer can do to clear it, is always `null`. These entries make up `enforcement_actions`, an empty list when nothing is open.